**Q: Inherited a service that uses the beta header `mcp-client-2025-04-04` for Claude's MCP connector. Can I just swap the header string and ship?**

The header is only half of the migration. `mcp-client-2025-04-04` is deprecated, and moving to `mcp-client-2025-11-20` takes two changes. Replace the beta header, and move tool configuration out of each MCP (Model Context Protocol) server definition into an MCPToolset object in the `tools` array.

A server named `example-mcp` that carried `"tool_configuration": {"enabled": true, "allowed_tools": ["tool1", "tool2"]}` drops that field, and the request gains:

```json
"tools": [
  {
    "type": "mcp_toolset",
    "mcp_server_name": "example-mcp",
    "default_config": {"enabled": false},
    "configs": {
      "tool1": {"enabled": true},
      "tool2": {"enabled": true}
    }
  }
]
```

The `type`, `url`, `name` and `authorization_token` fields stay in the `mcp_servers` entry.